**The loudest complaint isn't always the worst**

Sofia manages a mobile banking app. Requests for a dark theme arrive constantly, while a smaller group of customers reports failed transfers. Her spreadsheet sorts by count, so the cosmetic request always lands on top, and she reorders the list by hand before planning.

When she synthesizes feedback in Claude Cowork, she can state both ranking criteria in the prompt. After asking Claude to cluster the feedback into themes, she adds:

```
count how often each shows up and how severe it is
```

Naming frequency and severity together tells Claude how she wants the themes ranked. They come back ordered by what matters to planning rather than just by how often they came up, which is the ordering Sofia needs in her one-page Voice of Customer brief for roadmap review.